Amara mentors junior developers at a web agency. One of them opened Claude Code for the first time, asked it to rebuild an entire checkout flow, felt lost in the result, and gave up. Amara wants a gentler way in.

New Claude Code users do well to begin with guided usage. They can ask questions about the codebase, or hand over smaller bug fixes and feature requests. For each task, they ask Claude Code to make a plan, check its suggestions, and give feedback whenever it goes off-track.

Amara has her mentee ask how the cart module works, then request a plan for fixing one rounding bug and review that plan closely. Over time, as users come to understand this way of working, they get more effective at letting Claude Code run more agentically.